**The `should_trigger` label in Agent Skills eval queries**

`should_trigger` is the boolean attached to each trigger eval query, a test prompt for an Agent Skill's `description`. It states the expected outcome and determines what counts as a pass. With `true`, the query passes when the skill was invoked. With `false`, the query passes when the skill was not invoked. The following entry passes only if the agent leaves the skill alone:

```json
{ "query": "whats the quickest way to convert this json file to yaml", "should_trigger": false }
```